SWE-bench Pro, Scale AI's 2025 benchmark of long-horizon software engineering tasks for AI agents, enters Anthropic's cost and score measurements for Claude models as a subset of 482 problems. Those problems were selected because they are compatible with Anthropic's evaluation harness. Scores on the subset cannot be compared with the public leaderboard. They also cannot be compared with the SWE-bench Pro results in the Claude Opus 5.5 system card, since the system card's runs used `max` effort and a different problem set.